Length calibration for written deliverables is a prompt instruction for Claude Opus 5 that keeps the files it saves to disk proportionate to the job. Reports, Markdown documents and summaries from Claude Opus 5 often come out longer than those from prior models. This tendency is separate from conversational verbosity, meaning the length of chat replies. A product that includes documents authored by Claude should state the expected length explicitly, for example:

```text
Match the length of written documents to what the task needs: cover the substance, but do not pad with filler sections, redundant summaries, or boilerplate.
```